**How should my client react to a 429 while reading Claude Academy enrollments? Right now a pool of workers just retries immediately.**

Change both habits. A 429 from `GET /v1/organizations/academy/enrollments` means that your organization sent too many requests. Read the `retry-after` header, wait the number of seconds it gives, and then try again. Also replace the worker pool with sequential calls, sending one request at a time.

This endpoint has a rate limit of its own besides the Admin API's rate limit, so pacing your client against the general limit alone isn't enough. In Python, given the 429 response's headers:

```python
import time

time.sleep(float(headers["retry-after"]))
```